HIPAA readiness and a Business Associate Agreement (BAA) affect Enterprise Frontier Safeguards (EFS, in beta) differently on Claude Platform on AWS. An organization that has HIPAA readiness turned on can't get EFS. A BAA with Anthropic is not, taken alone, an obstacle to using EFS on this platform. The BAA doesn't cover EFS, which is not a HIPAA-eligible service, so protected health information (PHI) must not be sent to a workspace that uses EFS.